Ratings for a chess club's league come out slightly wrong, and the Go developer behind the club's site cannot tell why. Claude computes them with the code execution tool, and the logs record only what came back, never what Claude sent to the tool.

On the Claude API, code execution and web search are server-executed tools, and in the Anthropic Go SDK a call to such a tool shows up in `response.Content` as an `anthropic.ServerToolUseBlock`. That block has the two things worth logging: `b.Name` holds the server tool's name, and `b.JSON.Input.Raw()` returns the input as a raw JSON string.

```go
for _, block := range response.Content {
    switch b := block.AsAny().(type) {
    case anthropic.ServerToolUseBlock:
        log.Println("server tool:", b.Name)
        log.Println("raw input:", b.JSON.Input.Raw())
    }
}
```

The output of the call lives in a separate result block, such as `anthropic.BashCodeExecutionToolResultBlock`, so the developer can log the input and the result side by side.